A product manager at a car maker wants a configurator page and doubts that generated screens will respect the brand's fonts and margins. In Bolt, built by StackBlitz on the Claude Agent SDK, he selects the company's design system once it has been indexed, then prompts Bolt to build the page. The output follows the company's actual components, typography and spacing. The agent then checks its own work in a review loop. Dominic Elm, Founding Engineer at StackBlitz, described the loop this way: "You build something and then you check again: does this match what it's supposed to look like?" He compared it to how a developer would verify output against a Figma file.